Automatic caching does nothing extra when the last block of a Claude Messages API request already has an explicit `cache_control` with the same TTL (cache lifetime). The top-level field is then a no-op and raises no error, as in this request:

```json
{
  "model": "claude-opus-5-6",
  "max_tokens": 1024,
  "cache_control": { "type": "ephemeral" },
  "messages": [
    {
      "role": "user",
      "content": [
        {
          "type": "text",
          "text": "What are the key terms?",
          "cache_control": { "type": "ephemeral" }
        }
      ]
    }
  ]
}
```

A different TTL on that block would instead cause a 400 error.